A Business Associate Agreement (BAA) does not cover Enterprise Frontier Safeguards, and for that reason an organization with a BAA can have a Claude API Workspace update refused with nothing changed. The remedy is in the Claude Console: make the change there and confirm that the Workspace won't be sent protected health information (PHI). Update Workspace signals this case with HTTP status 400 and the code `baa_confirmation_required`.